An incident-review assistant for an operations team reads logs from six services before drafting a timeline. By the fourth log its context is crowded with raw lines, and the services are handled strictly one after another.

A multiagent session in Claude Managed Agents (beta) addresses both symptoms. The main agent becomes a coordinator that delegates each service's log to a subagent. Each delegated piece runs in its own thread, an isolated event stream that starts with a fresh context window. The threads run in parallel in the same container, so they all work from the same filesystem where the logs sit.

Only each subagent's report comes back to the coordinator. The raw log lines stay in the subagent threads, which keeps the coordinator's context small while it combines six reports into the timeline. The developer enables this with a `multiagent` block on the agent's config.